Connector removal is an Owner step in the response to a compromised MCP tunnel in Claude Enterprise, where "Owner" means an Owner or the Primary Owner. The Owner opens [Organization settings > Connectors](https://claude.ai/admin-settings/connectors) and deletes every custom connector whose target is the tunnel domain. Nothing needs doing here if the connectors for that tunnel are already gone. Connectors come back later, with new URLs, when the replacement tunnel is set up.